**Decision guide: handling search results in Brand Voice discovery**

The discover-brand skill, part of Tribe AI's Brand Voice plugin for Claude Cowork, gives Claude rules for situations that arise while it searches a company's platforms for brand material. The skill ranks sources into triage tiers, including AUTHORITATIVE and CONVERSATIONAL.

**The same content appears on two platforms.** Prefer the version that was updated most recently. Tracking source URLs is the way to detect that two results are one document.

**Notion returned a result that lives on another platform.** Notion AI Search federates across connected sources, so make a note of the result to avoid searching for it twice.

**The source is operational, conversational or contextual.** Concentrate on content from the last 12 months.

**The target is an explicit brand document, such as a style guide or brand book.** This is the only case in which the search should reach further back than 12 months.

**A source is more than 12 months old and is not AUTHORITATIVE.** Flag it, because it may reflect outdated positioning.

**The result is a Slack message.** Slack is a conversational source, so rank it in the CONVERSATIONAL tier. A recent message may reveal a brand change that no formal document records yet.

**A platform returns zero results.** Retry with broader queries such as "marketing" or "sales", and confirm that the platform is actually connected and authenticated. Record the gap in the discovery report, since the absence of content on a platform is useful information in itself.